A help desk technician gets a ticket that says only, "I can't use memory in Claude, but my colleague can." He needs an orderly way to find which setting is responsible.

In a Claude Enterprise organization, feature access follows a four-level precedence chain, and the most restrictive level wins. He can check the levels in order:

1. Platform-level overrides, which Anthropic may set as part of the contract.
2. The organization-level setting, toggled by an Owner or Primary Owner.
3. Custom role permissions, where any of the member's custom roles can grant the feature. These apply to members whose role is "Custom."
4. The user-level setting, where a member can disable the feature personally.

Because a colleague has memory, the last two levels are the likelier culprits. The chain applies to capabilities, not to admin permissions.